**Questions about getting value from Claude Cowork over time**

*Why customize Claude Cowork at all?*
Claude Cowork carries out full tasks across your files and tools. Setup done once carries forward, so each later task opens with your systems connected and your team's process in place.

*What is there to customize?*
There are three levels. The first is context and tools: connectors, which link Claude to your work systems, and Instructions, which are your standing rules. The second is capturing a process in Skills, instruction files for repeatable tasks. The third is bundling and sharing through plugins, which package skills and connectors for teammates.

*Is it necessary to do all three at once?*
Most people don't. The usual path begins with connectors and Instructions. A skill gets written after the same task has been run a few times, and it gets shared once a teammate asks how to set theirs up the same way.

*Can a task run without me starting it?*
Yes, as a scheduled task. It runs a prompt at a set time and can reach everything you have connected, so a Skill you wrote could run every weekday at 9am. To create one, ask Claude in any conversation.

*What if I want a view I can come back to?*
Use an artifact. Artifacts are dashboards, trackers and comparison views, and they remain in the sidebar between sessions. Open one whenever you like and ask Claude to refresh it with current data from your connectors.

*Which of those two fits my need?*
A scheduled task suits work that should happen at a fixed time. An artifact suits information that you want to keep, reopen and have Claude update on request.